**Code review: a Python helper that maps Claude's points onto the original image**

The submitted helper converts a point returned by a standard-tier Claude model (any model other than Claude 4.7 and later) back to the full-size image:

```python
import math

def to_original(x, y, width, height):
    scale = 1568 / max(width, height)
    w = math.ceil(width * scale / 28) * 28
    h = math.ceil(height * scale / 28) * 28
    return x * width / w, y * height / h
```

**Scaling to the edge limit.** The Claude API resizes to the largest aspect-preserving size that fits both the long-edge limit and the limit on visual tokens, the unit of image cost. For most photos and screenshots the token limit is the one that binds. On this tier 1920x1080 becomes 1456x819, while `scale` assumes 1568x882.

**Dividing by the padded size.** Rounding up to 28 reproduces Claude's padding. That padding goes on the bottom and right and leaves the origin in place, so the divisor must be the resized size before padding.

**No clamping.** Limit x and y to the resized dimensions before scaling.

The revised version takes a resized size computed from the called model's limits, since the wrong tier silently shifts all results:

```python
def to_original(x, y, original_width, original_height, resized_width, resized_height):
    x = min(max(x, 0), resized_width)
    y = min(max(y, 0), resized_height)
    return (x * original_width / resized_width,
            y * original_height / resized_height)
```

**A note for the planned port.** The API's size calculation rounds exact halves to the even neighbor, as Python's `round()` does. If the resized-size computation moves to another language, check that language's rounding and reproduce half-to-even behavior.